# How to Raise an Access or Repository Need with the MCP Infrastructure Working Group

These steps are for leads and maintainers in the Model Context Protocol (MCP) project who need accounts, permissions or repositories, which are areas that the MCP Infrastructure Working Group (Infrastructure WG) covers.

1. **Confirm that the need is in scope.** Access and accounts include organization invitations, team membership, permissions and account provisioning. GitHub administration includes creating and configuring repositories, managing teams and access, and automating common administrative tasks. Group setup covers repositories, permissions, email, meetings and other resources, and it applies to approved MCP groups.

2. **Check whether it concerns your own group's contributors.** The scope includes letting authorized leads of MCP working groups invite contributors to the organization and manage access for their own groups. This extends to contributors who cannot yet open pull requests.

3. **Know where access lives.** Access is managed in the GitHub repository modelcontextprotocol/access.

4. **Start the conversation on Discord.** Coordination begins in the Infrastructure Working Group discussion on MCP's Discord.

5. **Watch for a working session.** These sessions review priorities, designs and ongoing work. They are held as needed at first, and meetings will be published at meet.modelcontextprotocol.io.

Two related requests follow other routes. If you want to become a Member of the Infrastructure WG itself, approval rests with Infrastructure WG Member sponsors. If your need would require the Infrastructure WG to expand its scope, Core Maintainer approval is required. The MCP Working and Interest Groups governance rules apply to the group throughout.